**Q: Does the Zoom Video SDK Linux example bot need a session password on the command line?**

No, the password is optional. The bot in the Zoom plugin's session-join example expects `<session_name> <user_name> <jwt_token> [session_password]`, where only the first three arguments are required. With fewer than those (`argc < 4`), it prints a usage line and returns 1. When the fourth argument is absent, it falls back to an empty string:

```cpp
if (argc < 4) {
    printf("Usage: %s <session_name> <user_name> <jwt_token> [session_password]\n", argv[0]);
    return 1;
}

const char* sessionName = argv[1];
const char* userName = argv[2];
const char* jwtToken = argv[3];
const char* sessionPassword = (argc >= 5) ? argv[4] : "";
```